**Q: I've run MCP servers for a while, but my new one for Claude file transfers rejects requests with `421`, and a browser-based client gets `403` with `Invalid Origin`. Same setting for both?**

They are two separate settings. A `421`, or a `403` with `Invalid Host`, concerns your own host name. List it in `allowed_hosts` if the server is written in Python, or in `hostHeaderValidation` if it's TypeScript.

A `403` with `Invalid Origin` for a browser-based client concerns that client. In Python, list the client's origin in `allowed_origins`. In TypeScript, list the client's host name in `originValidation`. The value differs by language for this second setting: Python takes the origin, and TypeScript takes the host name.